**Getting current Expo documentation to an agent**

An agent working on a mobile app with Expo may need to look something up in Expo's documentation. It can both search and read the latest version of that documentation, rather than only one or the other. The Claude marketplace listing for the Expo connector names this capability Docs and counts it among the connector's key features.